Data and note blocks on a DrugBank project page are covered by ten listed tools: `add_data_block`, `add_note_block`, `get_block`, `update_data_block`, `update_note_block`, `refresh_data_block`, `move_block`, `restyle_block`, `remove_block` and `mark_block_reviewed`. Five more concern the projects themselves: `create_project`, `get_project`, `list_projects`, `update_project_overview` and `set_project_status`. All fifteen appear in the tool list of the DrugBank plugin in the Claude marketplace.